**I have a thread ID. Is that enough to archive it in Managed Agents on Bedrock, or do I need something else?**

The thread ID alone is not enough. The beta Archive Session Thread endpoint for Managed Agents on Amazon Bedrock has two path parameters, and both are strings. The first, `session_id`, is the unique identifier of the session that the thread belongs to. The second, `thread_id`, is the unique identifier of the thread you want to archive. Both go into the URL:

```
POST /anthropic/v1/sessions/{session_id}/threads/{thread_id}/archive
```

If you already hold the thread object, its `session_id` field tells you which session the thread belongs to, so you can fill in the first parameter from there.